Newly hired at an event-staging company, a developer inherits an internal crew-briefing generator and has no idea how far a predecessor got with requesting Anthropic's safeguards program.

The **Enterprise Frontier Safeguards** card in the Verification Portal answers that for EFS (in beta) on Claude Models on Google Cloud (Anthropic managed):

- **Apply** means that the company still has to submit an application.
- **View** means that it already applied. On the application's page, **Finish setup** leads to the terms. If that button isn't shown, the company waits for the decision.

The portal opens from the Claude Console's Programs page with **Open Verification Portal**. If it won't open, or if neither case explains why the organization has no access, the developer should ask the Anthropic account team or contact support.